**"Edit environment" for a running cloud session**

**Edit environment** is the menu item for changing the cloud environment of a Claude Code cloud session that is your own and is already running. To find it at claude.ai/code, open the **⋯** menu after the session title at the top. You need this route because the environment selector under the message box appears only until you send a new session's first message.